Anyone looking for a Code w/ Claude 2026 talk on how AI applies to patent law can find a recording on claude.com. The talk deals with a profession where research across millions of documents meets the need to understand novel inventions in technical detail. That session carried the title "Where code meets court: AI at the legal-technical frontier."